A dental-supply ordering assistant keeps one connection ID per practice in its database, and the developer suspects some practices have linked more than once since then. She wants Anthropic's own list to compare against.

In Claude Platform OAuth linked billing (beta), a connection (`ocon_…`) is the record tying a customer's Claude organization to a user profile. The response of `GET /v1/user_profiles/{id}`, called with `oauth_app_id` and the `user-profiles-search-2026-08-30` beta header, includes `oauth_connections.data`, which lists that profile's connections to her app. The list comes back whatever the status is: `connected`, `disconnected` or `not_connected`. It holds at most 100 entries, and `truncated` is set when the list might be incomplete. Her comparison script should read `truncated` before concluding that a connection missing from the list doesn't exist.